Dev manages a youth sports nonprofit. He typed "draw my theory of change" into Claude with a short program description and received a tidy row of boxes. It looked fine, but it told him nothing about where the reasoning might fail.

The wording of the prompt explains the result. A theory of change is the causal chain from a program's inputs to its impact, and a plain request to draw one tends to give a static diagram of boxes without the stress-test. Asking Claude "where are the weak links" is what gets clickable arrows with assumptions underneath them, because the phrase tells Claude to concentrate on the connections between steps. Dev should describe the program again, ask for the theory of change, and end with "Where are the weak links?" He can then click each arrow to read the assumption it depends on.